**Q: I got `previous_message_not_found` in my Claude Messages API cache diagnostics. I've compared my two requests three times and can't find what I changed. What am I missing?**

Possibly nothing, because this reason says nothing about whether your request changed. The `cache_miss_reason` type `previous_message_not_found` means the API has no stored record of the request that `diagnostics.previous_message_id` references.

Differences in the request are reported under other types: `model_changed`, `system_changed`, `tools_changed` and `messages_changed`. Unlike those four, `previous_message_not_found` has no `cache_missed_input_tokens` field, and the object holds only its type:

```json
{"type": "previous_message_not_found"}
```